**The verifier key set of the Access Transparency transparency log**

Checkpoints of the Access Transparency transparency log (beta) are signed, and the public keys for checking them come from the Compliance API at `GET /v1/compliance/transparency_log/keys`. The request needs the `x-api-key` and `anthropic-version` headers. The response has this shape:

```json
{
  "type": "transparency_log_keys",
  "origin": "axt.anthropic.com/25f6429a-3293-49bf-afed-cb312911554b",
  "log_keys": [
    {
      "verifier_key": "axt.anthropic.com/25f6429a-3293-49bf-afed-cb312911554b+<key_hash>+<base64 key>",
      "key_hash": "<8 lowercase hex digits>",
      "fingerprint": "<64 lowercase hex digits>",
      "algorithm": "ecdsa_p256_sha256",
      "public_key": "<base64 DER SubjectPublicKeyInfo>"
    }
  ]
}
```

The `type` is the constant `transparency_log_keys`. The `origin` repeats the first line of every checkpoint in this log, but only as information; a verifier tests checkpoints against an origin that it builds itself from the organization UUID.

At least one key is always present in `log_keys`. ECDSA keys lead the array and other algorithms follow. Inside each algorithm's group, the key currently signing new checkpoints is first, and the others run from newest to oldest.

Five fields describe a key. `public_key` holds the base64 DER `SubjectPublicKeyInfo`, and `fingerprint` is the SHA-256 of that DER structure. `key_hash` matches the key to a checkpoint's signature line. `algorithm` names the key type, such as `ecdsa_p256_sha256` or `ml_dsa_65`, and a verifier skips types it cannot handle. `verifier_key` packages the key as a C2SP note-verifier string, `<origin>+<key_hash>+<base64 key>`.

The base64 segment of `verifier_key` decodes to a type identifier and then the DER public key. ECDSA keys use the single byte `0x02`, and tlog-tiles tooling with ECDSA note key support, such as the Go module `github.com/transparency-dev/formats`, accepts the string. ML-DSA-65 keys use the byte `0xff` followed by the text `axt.anthropic.com/ml-dsa-65`.